**Q: I believe `small` is the default size for Clinical Trial Forecast, but I'm supposed to try `test` first. Is that so, and how do the sizes differ?**

That's right. Anthropic's Clinical Trial Forecast README makes `small` the default and recommends starting with `test` to check your setup. The four sizes differ in how many trial fact cards, research questions and model rounds they use:

| Size | Trial cards | Research questions | Model rounds |
|---|---|---|---|
| `test` | 3 | 2 | 1 |
| `small` (default) | 8 | up to 8 | up to 2 |
| `medium` | 15 | up to 48 | up to 3 |
| `full` | 25 | up to 128 | up to 3 |

Larger sizes take longer. According to the README, a run can last from about an hour to most of a day.